**Q: Managed Agents, Python. How do I get my repo into the session, on `main`?**

Pass a `github_repository` entry in `resources` when you call `client.beta.sessions.create` for your Claude Managed Agents session:

```python
import os

session = client.beta.sessions.create(
    agent=agent.id,
    environment_id=env_id,
    resources=[{
        "type": "github_repository",
        "url": "https://github.com/owner/repo",
        "authorization_token": os.environ["GITHUB_TOKEN"],
        "checkout": {"type": "branch", "name": "main"},
    }],
)
```

`agent.id` comes from the agent you created earlier, and `env_id` identifies the environment. The `type`, `url` and `authorization_token` fields are required; the token is a GitHub Personal Access Token with access to the repository. `checkout` is optional and falls back to the repo's default branch. The clone happens during session initialization, before the agent starts executing, and lands in `/workspace/<repo-name>` unless you set `mount_path`.